**Context reset and model fallback after a refusal**

A context reset and a fallback are two responses to a safety classifier refusal (`stop_reason: "refusal"`) on Claude Opus 5.6. The reset matters because a conversation that keeps the refused request can be refused again until its context is reset. Informing the model that a classifier stopped its response does not change that. A fallback takes a different route: the application retries the refused request on another model.